On AWS, three routes to Claude offer reasoning before an answer as a stable feature: Amazon Bedrock, Amazon Bedrock (bedrock-runtime), and Claude Platform on AWS. Google Cloud has two, the Anthropic managed and the Google managed forms of Claude Models on Google Cloud. Microsoft Foundry and the Claude API itself complete the list. The feature that all seven support as stable is Claude's thinking.